The prebuilt toolset of Claude Managed Agents, Anthropic's hosted agent service, is declared as `agent_toolset_20260401`. It bundles eight tools that run for the agent: `bash`, `read`, `write`, `edit`, `glob`, `grep`, `web_fetch` and `web_search`. Declaring it with only its type switches every one of them on:

```yaml
{type: agent_toolset_20260401}
```

That short form includes `web_fetch` and `web_search`, so an agent configured this way has both web tools unless its `configs` list turns them off.